Three conditions have to hold together before an event in a clinical trial counts as an unanticipated problem: the protocol, consent form, investigator brochure or device labeling did not describe its nature, severity or frequency; taking part in the research is related or possibly related to it; and it points to a greater risk of harm for participants or others than had been known or recognized. One or two of these are not enough. This definition, attributed to OHRP/FDA, is the one that the clinical-trial-protocol skill in the anthropics/healthcare repository uses for Section 8.4 of a protocol.